**Q: How do I size my Claude Code mod's UI so it fits a pane sitting beside the transcript?**

Read the size from the props in your `ui.render` hook, the hook that returns a tree of elements for Claude Code to draw. For width, draw to `e.props.bodyColumns`, which applies to a `Pane` or the band.

For height, check the placement. A `Pane` beside the transcript has `e.props.placement` equal to `'dock'`, and `e.props.scroll.bodyRows` then tells you how many rows the pane has for your tree. In JavaScript:

```js
// inside the ui.render hook, for a Pane
const width = e.props.bodyColumns
if (e.props.placement === 'dock') {
  const height = e.props.scroll.bodyRows
}
```

If the tree ends up taller than the pane, it scrolls as a whole.